**Finishing a quote with no CAD model**

A plant whose Fusion connection is missing can still run a make-to-order inquiry through the whole quoting chain. No estimating model of the part gets built, and the internal sheet states this with the line "Fusion not connected — no model built." Lack of Fusion is never a reason to halt at step 7, although the estimator's review at Gate 3 remains a mandatory stop. This behavior is written into the design step (step 7) of `rfq-to-quote`, one of the skills in the Claude for Manufacturing plugin.